**Q: I keep my CRM tidy and I'm a little nervous here. If I use the lead-finder skill from Anthropic's Small Business plugin, will new prospects just appear in it?**

The lead-finder skill tells Claude not to write to your CRM, the system that holds your customer records, without approval. Claude is instructed to state exactly what will be created, including the tag and the confirmation that nothing existing changes, and then wait for a yes. Creating the records first and mentioning it afterward is listed as the wrong way. The skill's gotchas file gives the reason: a bulk import of 47 companies and 39 contacts into a live CRM takes hours to unwind if the owner did not want it, and there is no undo button the owner can reach.